# Troubleshooting entry: certificate purpose and client certificate errors in Claude Desktop on 3P

These entries apply to Claude Desktop on third-party (3P) when it connects through an LLM gateway, the server that receives the app's requests and passes them to a model provider behind it. Both errors involve TLS certificates, but one concerns the gateway's certificates and the other concerns the device's.

**Symptom: `Unable to connect to API (INVALID_PURPOSE)`**

One of the certificates in the gateway's chain isn't valid for its purpose. There are two possible faults:

- A root or intermediate certificate isn't marked as a certificate authority.
- A certificate's extended key usage leaves out server authentication.

Check the private root and intermediate certificates behind the gateway's address.

**Symptom: `Unable to connect to API (EPROTO)` or `No required SSL certificate was sent`**

Either message can appear when the gateway requires a client certificate and Claude Code, which makes the session's requests, has none. A passing **Test connection** doesn't rule this out, because sessions can fail even when the test succeeds. Set up a client certificate on the device.

**Variant: the Code tab works and the Claude tab fails**

Open `~/.claude/settings.json` and look for `CLAUDE_CODE_CLIENT_CERT` and `CLAUDE_CODE_CLIENT_KEY`. Sessions in the Claude tab don't read that file, so a certificate configured there never reaches them. Move each `CLAUDE_CODE_CLIENT_*` variable to Claude Code managed settings.